# Licensing of the Claude SDKs and the ant CLI from API version 2026-10-21

The Claude SDKs and the `ant` command-line tool move to a new license with the first releases that use API version `2026-10-21`. From those releases on, the terms are the Apache License, Version 2.0. Versions published earlier keep the MIT License. Source code needs no modification because of this, and the only task falls to teams that track dependency licenses, who should revise their entries.

Three languages have additional packages, and the change reaches them as follows.

**TypeScript.** The platform packages switch when each reaches its own 1.0.0 release. There are five:

- `@anthropic-ai/bedrock-sdk`
- `@anthropic-ai/vertex-sdk`
- `@anthropic-ai/foundry-sdk`
- `@anthropic-ai/aws-sdk`
- `@anthropic-ai/google-cloud-sdk`

The core `@anthropic-ai/sdk` package first uses the new API version at 1.0.0.

**C#.** The core `Anthropic` package adopts the new API version at 13.0.0, while six other packages are relicensed at their own version 1.0.0:

- `Anthropic.Bedrock`
- `Anthropic.Vertex`
- `Anthropic.Foundry`
- `Anthropic.Aws`
- `Anthropic.GoogleCloud`
- `Anthropic.Mcp`

**Java.** No artifact is left out: everything under `com.anthropic` is covered by the move from MIT to Apache 2.0.

The applicable license follows the version of the package in use. A C# project that still depends on a release of `Anthropic.Mcp` below 1.0.0 lists that package as MIT, and lists it as Apache 2.0 after moving it to 1.0.0.